**`betas` on `anthropic_beta_vault_credentials`**

`betas` is an optional List of String argument of `anthropic_beta_vault_credentials`, the data source in the public beta Anthropic Terraform provider that lists a vault's credentials. Values placed in it are sent in the `anthropic-beta` header. They are additions rather than replacements: the header always carries `managed-agents-2026-04-01`, and it also carries whatever the provider's own `betas` setting holds.

```hcl
data "anthropic_beta_vault_credentials" "example" {
  vault_id = var.vault_id
  betas    = var.extra_betas
}
```